A creative writing tutor asks students to develop a short story with an AI over a month. Some collaborations clearly deepen while others seem to restart from zero each week, and he cannot explain the difference to the class.

Claude Academy's Teaching AI Fluency course gives him three things to look for. It uses the term cognitive environment for a context in which humans and AI work together effectively, and it says successful ones include:

- shared vocabulary,
- established interaction patterns,
- mechanisms for building on previous exchanges.

These come from the lesson on the Description-Discernment loop, which is about building shared context through sustained conversation. The tutor can review a student's log against each item. He might check whether the student and the AI have common names for characters and themes, whether they have a settled way of trading drafts, and whether later exchanges draw on earlier ones.